The reg-gap-analysis skill in the ai-governance-legal plugin of Anthropic's claude-for-legal repository accepts work from use case triage, another of the plugin's workflows. If a newly triaged AI use case hits a regulatory trigger, the gap analysis runs on the specific requirement for that use case type. The gap analysis itself compares what a regulation requires with what the team currently does and lists what is missing.